Tool use examples, supplied in a tool's `input_examples`, can be combined with the Claude API's tool search tool. A tool marked `defer_loading: true` stays out of the context window until a search finds it. At that moment the API expands the discovered tool for Claude, and the expansion includes the `input_examples` together with the definition itself. Deferring a tool is therefore no reason to strip its examples.